**When a Zoom App gets full user data and all APIs**

Full user data and access to every API become available to a Zoom App once the participant has authorized that app. From then on, this Zoom Apps SDK call comes back with the full data rather than the reduced results of the earlier states:

```javascript
const user = await zoomSdk.getUserContext();
```

The Zoom plugin in Anthropic's `knowledge-work-plugins` repository lists three guest mode states in its example on the subject, and the one that carries this complete access is called Authorized.